The m5-onboard skill, which flashes firmware onto M5Stack ESP32 devices as part of the cwc-makers plugin, keeps downloaded firmware in a cache at `~/.cache/m5-onboard/`, or at `$XDG_CACHE_HOME/m5-onboard/`. If the directory is missing, it is created at mode 0700. Each cache file is MD5-verified when written and verified again on a cache hit. Clearing the cache is safe, because the next run downloads the firmware again.